Compaction in the Claude API replaces only an agent's older messages with a summary; the system prompt stays as it is. This matters for the memory tool, because the API adds text to the system prompt telling Claude to view the memory folder first whenever that tool is in the tools list. The instruction is still there after a compaction, so you don't need to resend notes. Claude can view a saved note, and your code returns its contents.